**Claude Mythos 5.2 and 5.1: who can call them**

Claude Mythos models on Amazon Bedrock have limited availability. An organization can use them only after being verified through one of Anthropic's verification programs, such as the Cyber Verification Program. Claude Mythos 5.2 has the base ID `anthropic.claude-mythos-5-2` and takes the `global`, `us` and `eu` inference profile prefixes. Claude Mythos 5.1 has the base ID `anthropic.claude-mythos-5-1` and takes `global` and `us`.